The key that a newsroom's headline-testing service was given is not tied to any single workspace. The developer wiring the service to the Claude API in TypeScript needs its requests to say which workspace they are for, and he would rather not repeat that in every call.

For an API key that is not scoped to one workspace, the request names the workspace in the `anthropic-workspace-id` header. The Claude API TypeScript client accepts it at construction through `defaultHeaders`:

```typescript
import Anthropic from "@anthropic-ai/sdk";

const client = new Anthropic({
  defaultHeaders: { "anthropic-workspace-id": "wrkspc_..." },
});
```

He replaces `wrkspc_...` with the id of the intended workspace and then calls `client.messages.create` as usual. The header holds only the workspace id. Since no `apiKey` option is passed here, the client resolves credentials from the environment, for example from `ANTHROPIC_API_KEY`.